If an agent built with Claude Managed Agents has no built-in way to fetch a URL or search the web whichever model it uses, the platform may be the explanation. One platform offers Managed Agents in beta with all models but leaves out the web fetch (`web_fetch`) and web search (`web_search`) tools. That platform is Amazon Bedrock.